**Q: I used Anthropic's $0.08 per session-hour to forecast our Managed Agents spend on Amazon Bedrock. Safe assumption?**

No. On Amazon Bedrock, AWS is the party that bills Claude Managed Agents usage, and the Managed Agents rates that Anthropic lists, including $0.08 USD per session-hour of runtime, don't apply there. A Bedrock forecast built on those figures rests on the wrong price list, so base it on what AWS bills instead. Claude Platform on AWS is a different case despite the similar name: there, the token and runtime charges of a Claude Managed Agents session convert to Claude Consumption Units at the standard rate.